The first words of each answer matter to a voice-coaching app that displays warm-up instructions live. Its Python code submits the singer's question, then connects to listen, and sometimes the answer appears only as one finished block.

In Claude Managed Agents (beta, header `managed-agents-2026-04-01`), a connection opened after a model request started receives no event deltas, the live text fragments, for that in-flight event, and missed ones can't be re-requested. Open the stream first and send from inside its `with` block:

```python
with client.beta.sessions.events.stream(
    session.id, event_deltas=["agent.message"]
) as stream:
    client.beta.sessions.events.send(
        session.id,
        events=[{
            "type": "user.message",
            "content": [{"type": "text", "text": "Plan a five-minute warm-up."}],
        }],
    )
    for event in stream:
        match event.type:
            case "event_delta":
                print(event.delta.content.text, end="")
            case "session.status_idle":
                break
```

The `match` on `event.type` is also where the app adds its `agent.message` case, which renders the authoritative text.